**Q: Yesterday I chose "keep" when leaving a Claude Code worktree. How do I get back into it, conversation and all?**

Run this from your main checkout, using the session ID that Claude Code printed when you exited:

```bash
claude --worktree <name> --resume <session-id>
```

For `<name>`, use the worktree's folder name under `.claude/worktrees/`, typing `/` in place of any `+`. A folder called `feature-auth` is entered as is. A folder called `fix+login` is entered as `fix/login`:

```bash
claude --worktree fix/login --resume <session-id>
```

This works because keeping a worktree at exit preserves both its directory and its branch.